**Hosting your own sandbox, adding memory and configuring web search for Managed Agents**

A team that hosts its own sandbox for Claude Managed Agents and wants memory there needs the Anthropic TypeScript SDK release of 2026-08-19, version 0.120.0. Configuring web search for Managed Agents traces to that version as well. The underlying ability to self-host the sandbox is older: it arrived with its sandbox helpers on 2026-05-19, in version 0.97.0.